The Black Duck Security Scanner plugin, listed in the Claude marketplace, can scan for security vulnerabilities at three scopes: git changes, individual files, or full projects. Its listing attaches a warning to this capability: "scanned source content is transmitted to Black Duck's remote analysis endpoint for processing." The analysis itself is AI-powered and comes from Black Duck Signal.